Every Monday, an internal communications manager asks which rotating announcements are showing in which rooms. The analyst who answers her would like a report that looks things up without changing anything. The granular scopes reference in the Zoom plugin for Claude (anthropics/knowledge-work-plugins, oauth skill) points to one OAuth scope, the permission string paired with an endpoint, for reading Zoom Rooms Digital Signage library playlists:

```
zoom_rooms:read:digital_signage_library_playlists:admin
```

The same scope is also listed with a `:master` ending. According to the reference, it covers four endpoints: List Digital Signage library playlists, Get Digital Signage library playlist, Get Digital Signage library playlist content items, and List Digital Signage library playlist published rooms. With it, the analyst's report can list the playlists, open each one, show its content items and name the rooms where it is published.